A developer planning a personal-productivity agent for hundreds of customers sketches one shared container holding everybody's Slack and Notion tokens.

That design collides with a limit in Claude Managed Agents (beta, header `managed-agents-2026-04-01`): a vault holds a maximum of 20 credentials. A vault is the collection of credentials associated with one end user, so the fitting layout is one vault per customer, tagged for lookup. In the Python SDK:

```python
vault = client.beta.vaults.create(
    display_name="Alice",
    metadata={"external_user_id": "usr_abc123"},
)
```

Each customer's vault then has room for up to 20 credentials, and its ID goes into `vault_ids` when that customer's session is created. The developer counts the integrations a single customer could connect and checks that the total stays within 20.